**Q: Which share count goes in the denominator when Claude builds a model with the dcf-model skill, and is net debt the only thing standing between enterprise value and equity value?**

The dcf-model skill, found in the model-builder plugin of Anthropic's anthropics/financial-services repository, tells Claude to use diluted shares when calculating the implied price per share. That count includes options, RSUs (restricted stock units) and convertible securities. Net debt is the main item in the bridge from enterprise value to equity value, but the skill names three other adjustments to make if they are applicable to the company: minority interests, pension liabilities and operating lease obligations.